The string `"direct"` and three dated code execution identifiers, `"code_execution_20250825"`, `"code_execution_20260120"` and `"code_execution_20260521"`, make up the full set of caller values for the Claude Messages API web search, web fetch and tool search tools. They belong in the `allowed_callers` array of the tool's entry in `tools`, a field that a request may leave out.

```json
{
  "type": "web_fetch_20260209",
  "name": "web_fetch",
  "allowed_callers": ["code_execution_20260120"]
}
```